Search results that are missing a site you expected can be a network configuration effect in Claude Managed Agents (beta). When a cloud environment uses `limited` networking, `web_search` drops results from hosts outside the permitted list, and `web_fetch` returns an error result to the agent for URLs on such hosts. Running on Anthropic's servers does not exempt either tool. The list in question is `allowed_hosts`, and adding a host there opens it to the sandbox as well as to the tools.